**Getting a customer-facing reply once a tool has run**

A computed quote does not go straight to the customer in Anthropic's Python support chatbot. The application adds it to the history as a `tool_result` message and asks `claude-opus-5-6` for a text reply based on that updated history. That text is stored under the `assistant` role and handed back to the caller. The request reuses the first call's model, system prompt and tools, with `messages` now including the result:

```python
self.anthropic.messages.create(
    model=MODEL,
    system=IDENTITY,
    max_tokens=max_tokens,
    messages=messages,
    tools=TOOLS,
)
```

This second `messages.create` request produces the object named `follow_up_response`.